**No real customer yet, and we can't pay for requests ourselves. Can we link our own organization to try things out?**

*Also, who do I talk to about this restriction?*

Yes, for as long as your app's status is **Testing**. An organization that Anthropic has limited to billing customers under Linked billing (a beta feature of Claude Platform OAuth) may, in that status, bill a user profile linked to the organization that owns the app. A user profile is the record that stands for a customer, and under this limit its `access_type` must be `passthrough`. In any other app status, the Claude API answers those requests with `linked_billing_required`.

Take questions about the limit to Anthropic support, or to your Anthropic account team if you have one.